**Briefing: Power BI Skills - Automations.app**

Power BI Skills - Automations.app is a plugin listed in the Claude marketplace. Its listing describes it as a set of Agent Skills for Power BI work and gives nine subject areas: semantic models, DAX, Power Query, refresh, security, report design, performance, governance, and marketing analytics. An "Add to Claude" link appears on the listing.

Under the heading "What's included", the listing names six skills, each with an identifier that starts with `power-bi-`:

- `power-bi-dax-measures`
- `power-bi-incremental-refresh`
- `power-bi-metric-reconciliation`
- `power-bi-performance-diagnostics`
- `power-bi-power-query`
- `power-bi-refresh-triage`

Two of these skills take their names straight from subject areas in the plugin's description, DAX and Power Query.

The DAX skill, `power-bi-dax-measures`, is described with two verbs, draft and debug. According to the listing, it applies them to Power BI DAX measures, filter context, ratios, and subtotal behavior. It therefore covers writing a measure as well as working out what is wrong with one.

For Power Query, the skill is `power-bi-power-query`, and the listing's verb for it is review. The things it reviews for Power BI are Power Query M transformations, data types, joins, query folding, and data quality.

A short way to keep the pair apart is by task: drafting or debugging a measure belongs to `power-bi-dax-measures`, while reviewing an M transformation or a join belongs to `power-bi-power-query`.